**Design Note: Watching Subagent Text in a Multi-Thread Managed Agents Session**

*Goal.* A dashboard built on Claude Managed Agents (beta) should show text from the primary thread and from subagent threads while the model writes it. The mechanism is live previews: `event_start` and `event_delta` events that precede the buffered `agent.message`.

*Constraint.* A connection previews assistant text on the thread it reads and nothing more. Work on any other thread is never previewed there, and neither are tool use, tool results or MCP results. The session-level stream's previews cover the primary thread, so one connection cannot serve the whole dashboard.

*Decision.* Open one connection per watched thread, each with its own accumulator and its own opt-in:

```
GET /v1/sessions/{sid}/threads/{tid}/stream?event_deltas%5B%5D=agent.message
```

The `%5B%5D` is the percent-encoded form of the brackets in `event_deltas[]`.

*Details that cause errors.*

- A thread's stream path ends in `/threads/{tid}/stream`. The suffix `/events/stream` belongs to the session-level stream, and `/threads/{tid}/events/stream` is not a real route.
- Every request must carry the managed-agents beta header. Without it the thread endpoints don't exist and the response is a 404, the same status that a mistyped path or ID produces.
- Preview types are limited to `agent.message` and `agent.thinking`. Any other value, or more than 100 values, yields a 400 that names `event_deltas`.

*Diagnosing an empty panel.* Suppose a panel receives buffered events and no previews. First confirm that its connection included `event_deltas[]`, since opting in applies to a single connection and not to the session. If it did, the turn ran on another thread, and `GET /v1/sessions/{sid}/threads` will show which one.